Moving from understanding a piece of work to actually getting it done is the purpose that one Claude marketplace listing gives for connecting Claude to a team's resources. The resources it names are the team's conversations, its documents, its skills and its business tools. The plugin that makes this connection, according to its own listing, is Type.